The denylist pattern for an `mcp_toolset` keeps all tools from a remote Model Context Protocol server enabled by default and disables unwanted ones by name. In the Claude Messages API's MCP connector (beta), each unwanted tool gets `enabled: false` in `configs`, the per-tool override object. Denylisting write or destructive tools is recommended when building read-only assistants, or when a human confirmation step should come before state changes.

```json
{
  "type": "mcp_toolset",
  "mcp_server_name": "google-calendar-mcp",
  "configs": {
    "delete_all_events": {"enabled": false},
    "share_calendar_publicly": {"enabled": false}
  }
}
```